**Q: Someone from IT mentioned our "parent org" for Claude. What is that, and does my small side project on the Claude Console need one too?**

A parent organization is a container that holds linked organizations. A company with Claude Enterprise normally has one. The organizations linked under it can be of either kind: Claude Enterprise organizations, for using Claude apps such as claude.ai, or Claude Console organizations, for building with the Claude API. Your company might have one of each under the same parent.

Your side project doesn't need a parent. A Claude Console organization can stand alone, with no parent organization above it.